**Pointing Claude Desktop on 3P at an Okta-protected Bedrock proxy**

To have users sign in with Okta and send inference through a proxy in front of Amazon Bedrock, an administrator supplies the provider, region, proxy URL, OIDC settings and model list in a `.mobileconfig` payload:

```xml
<key>inferenceProvider</key>
<string>bedrock</string>
<key>inferenceBedrockRegion</key>
<string>us-west-2</string>
<key>inferenceBedrockBaseUrl</key>
<string>https://bedrock-proxy.example.corp</string>
<key>inferenceCredentialKind</key>
<string>external-idp</string>
<key>inferenceIdpOidc</key>
<string>{"issuer":"https://YOUR_ORG.okta.com","clientId":"YOUR_CLIENT_ID","redirectPort":53180}</string>
<key>inferenceModels</key>
<string>["us.anthropic.claude-sonnet-5"]</string>
```

Claude Desktop on 3P must be 2.7032.0 or later. In the in-app configuration window, the matching **Credential kind** option is **Identity provider sign-in (OIDC)**. In the payload, the entry that selects this approach is `inferenceCredentialKind` with the value `external-idp`.